`\lib`, `\h` and `\bin` are the three Zoom Meeting SDK folders that a Windows developer works with. `\lib` holds link libraries, `\h` holds header files, and `\bin` holds runtime DLLs. According to the deployment guide in the partner-built Zoom plugin (Anthropic's knowledge-work-plugins repository), development requires files from all three folders. Deployment or release requires only one of them, `\bin`, whose runtime DLLs are copied to the app's directory.